**Q: We shipped a fix for another bug this week. Do I have to rebuild my Claude Code review eval from scratch to include it?**

No, the saved set carries over. Open Claude Code in your terminal at the repository root and run the command again:

```text
/eval-builder
```

Claude reuses the test set it saved in `.claude/code-review/eval/`, which is the list of past pull requests that `/code-review` is tested on. Ask Claude to add the pull request that introduced the bug you just fixed. Doing this after each fix keeps the set growing, and committing the folder shares it with your team.

Work on the test set counts toward your usage. `/eval-builder` is a public beta for Claude subscriptions on Claude Code v2.1.346 or later.